**Code review: an Outcomes stream consumer in Python**

This change prints grader feedback from a Claude Managed Agents (beta) session that uses Outcomes, the feature in which a grader agent checks a writer agent's work against a rubric. It uses the Anthropic Python SDK, with `client` and `session` created earlier.

```python
BETAS = ["managed-agents-2026-04-01"]

with client.beta.sessions.events.stream(session.id, betas=BETAS) as stream:
    for ev in stream:
        if ev.type == "span.outcome_evaluation_end":
            print(ev.explanation)
            if ev.result == "satisfied":
                break
```

**Approved as written.** Opening `client.beta.sessions.events.stream` in a `with` block, passing `betas=BETAS`, and dispatching on `ev.type` is the right structure.

**Blocking: the exit condition is incomplete.** `satisfied` is one of four terminal results. The others are `max_iterations_reached`, `failed` and `interrupted`, and this code doesn't break on any of them. `needs_revision` is the verdict that should keep the loop reading, since it means the writer will revise. Collect the terminal values in a set, store the verdict in `res`, and test membership.

**Suggestion: trim the feedback.** A raw `explanation` includes server boilerplate. It opens with "An independent grader found", marks criteria as "(met)", "(partially met)" or "(not met)", and finishes with a trailer beginning "Please revise your work". Two `re.sub` calls clear it before display.

```python
import re

BETAS = ["managed-agents-2026-04-01"]
TERMINAL = {"satisfied", "max_iterations_reached", "failed", "interrupted"}

res = None
with client.beta.sessions.events.stream(session.id, betas=BETAS) as stream:
    for ev in stream:
        if ev.type == "span.outcome_evaluation_end":
            res = ev.result
            s = re.sub(
                r"^An independent grader found.*?:\n\n- .*?\((?:partially |not )?met\): ",
                "",
                ev.explanation,
                count=1,
                flags=re.S,
            )
            s = re.sub(r"\n\nPlease revise your work.*$", "", s, flags=re.S)
            print(s)
            if res in TERMINAL:
                break
```

Callers can then inspect `res` to tell a pass from the other three endings.